**What replaces `nullable: true` when a value may be absent?**
*Two fields: a free-text middle name and a fixed marker that's either "vip" or nothing. Claude structured outputs rejected both.*

`nullable` comes from OpenAPI and isn't part of JSON Schema, so structured outputs (schema-constrained Claude responses) return a 400 error for it. The fix depends on the field. For the ordinary one, add `null` to a type list:

```json
{ "type": ["string", "null"] }
```

A schema that has `enum`, `const` or `allOf` takes a different form. Make it one branch of an `anyOf`, with `{"type": "null"}` as the other:

```json
{ "anyOf": [{ "const": "vip" }, { "type": "null" }] }
```

Claude 5.5 and earlier models have some different rules and limits.